Marco trains new hires at a logistics company and wants to record a video walkthrough of a Claude feature he just discovered, hoping to reuse the recording for a year. The feature is marked as an early look at something Anthropic is trying out.

That marking is the research preview label. In Claude, research preview means a feature is at an earlier stage of development than a beta feature. It offers a first look at something Anthropic is exploring, and it is more likely to change significantly before it becomes generally available. For Marco, this means a recording of a research preview feature may stop matching what trainees see. He can still try the feature, but he should plan to redo the walkthrough or wait until it is generally available.